How can you tell that legacy zero data retention (Legacy ZDR) is what stops a customer-managed encryption key (CMEK) from attaching to your Claude workspace? Read the wording of the refusal. A key requires a workspace that retains data, and when the workspace doesn't, Anthropic answers with this sentence: "CMEK keys can only be attached to workspaces in this organization that have inference data retention enabled." Select **Standard data retention** for the workspace before you try the key again.